**`max_tokens=16000` in compaction requests**

`max_tokens=16000` is the value that Anthropic's Python examples for threshold compaction use with `claude-opus-5-6`. Threshold compaction is the beta Claude API feature that summarizes older context when input tokens reach a threshold. On such a request, `max_tokens` also caps the summary, so the value should leave room for a long one.

```python
response = client.beta.messages.create(
    betas=["compact-2026-01-12"],
    model="claude-opus-5-6",
    # Also caps the summary, so leave room for a long one
    max_tokens=16000,
    messages=messages,
    context_management={"edits": [{"type": "compact_20260112"}]},
)
```